Every month end, a bookkeeper retypes invoice totals and line items that arrive in mixed formats. One vendor sends a PDF, another sends a photo of a paper invoice, a third sends an Office file and a fourth sends a spreadsheet. He wonders whether a single tool can read all of them.

Extend, a plugin in the Claude marketplace, addresses this case. Its listing says it pulls fields, tables and line items out of PDFs, images, Office files and spreadsheets. All four of his formats fall under those categories, and the three kinds of content the listing names are the kinds he copies by hand: single fields such as a total, whole tables, and itemized lines. The listing describes doing this work from chat.